Section 7 of the GNU GPL v3.0 lets a person who conveys a copy of a covered work remove, at their option, any additional permissions from that copy or from any part of it. Additional permissions are terms that make exceptions from one or more of the License's conditions. The same person may place additional permissions on material they added to the covered work, if they have or can give appropriate copyright permission for it. The license text is reproduced for FFmpeg 7.0.2 in THIRD_PARTY_NOTICES.md of the anthropics/skills GitHub repository.